Notes that Claude saved to memory and artifacts that a session published both survive when their Claude Tag session is deleted. Some data about the session itself also remains. What changes is that neither the session nor its transcript, the record of its work in Slack, comes back from the API any longer. This is the effect of deleting a session through the Compliance API, whose delete endpoint is in beta and requires the Enterprise plan with the API enabled.